When Anthropic has verified the identity of a plugin's developer, the Claude plugin marketplace on claude.com shows "Verified" in that plugin's developer tier field. One plugin listed at this tier is Base44, the plugin that provides CLI project management and JavaScript/TypeScript SDK development skills for building and deploying Base44 full-stack apps.